Working in corporate development, a manager is sizing up a possible acquisition. His questions concern past deals, private investors, unlisted companies, borrowing, shareholders and activist pressure, and he wants to know if a Claude data connection has tools named for those subjects.

Six tools of FactSet AI-Ready Data, the Claude marketplace listing that connects FactSet's financial data and analytics to Claude, carry such names. FactSet_MergersAcquisitions, FactSet_PrivateEquityVC and FactSet_PrivateCompany are three of them. The others are FactSet_DebtCapitalStructure, FactSet_Ownership and FactSet_CorporateActivismGovernance. All six belong to the 24 tools in the listing, which presents them by name only. The manager adds FactSet AI-Ready Data by selecting the listing's "Add to Claude" button.